# Worked Example: Four Adjustments in One Day with Claude Code

A developer uses Claude Code 2.1.172 through the Claude API and meets four small problems.

**The session is in the wrong folder.** Well into a long conversation, she needs to work in a different directory. She uses `/cd`, which version 2.1.169 (June 8, 2026) added to move a session to a new working directory while leaving the prompt cache unbroken mid-session.

**Something in her setup misbehaves.** She cannot tell whether a hook, a plugin or an MCP server is responsible, so she starts a session with all of them off:

```bash
claude --safe-mode
```

This troubleshooting flag also dates from version 2.1.169, as does its companion environment variable, `CLAUDE_CODE_SAFE_MODE`. The session starts without her CLAUDE.md, plugins, skills, hooks or MCP servers.

**She wants thinking turned off.** Her selected model thinks by default, so she launches with a flag:

```bash
claude --thinking disabled
```

Version 2.1.166 (June 6, 2026) made this flag disable thinking on such models via the Claude API, and it did the same for `MAX_THINKING_TOKENS=0` and the per-model thinking toggle. A colleague on a third-party provider would see no difference from that release, because behavior there was left unchanged.

**She considers `/loop` in a remote session.** Pending loops in remote sessions don't keep the container alive, which is why version 2.1.172 (June 10, 2026) stopped promoting `/loop` there. She decides not to count on a pending loop to keep her remote container alive.